A veterinary clinic's after-hours chat relays Claude's answers to pet owners through a helper that rejects anything that isn't a stream. Once the clinic moved the `anthropic` Python SDK from 0.x to 1.x, the helper began rejecting every reply:

```python
with client.messages.stream(...) as stream:
    if not isinstance(stream, anthropic.Stream):
        raise TypeError("expected a stream")
```

On 0.x this check passed only because of a compatibility shim, which issued a `DeprecationWarning`. Version 1.x removed the shim and the warning, so `isinstance(x, anthropic.Stream)` now gives `False` for objects from the `client.messages.stream()` helper. `isinstance(x, anthropic.AsyncStream)` behaves the same way in async code. The guard should name the helper's own class:

```python
from anthropic.lib.streaming import MessageStream

if not isinstance(stream, MessageStream):
    raise TypeError("expected a stream")
```

Async code checks for `AsyncMessageStream` from the same module.